Remote session transcripts in the Compliance API, available to Claude Enterprise organizations, record four kinds of content from a cloud session: user prompts, assistant responses, tool calls, and tool results. Thinking blocks and images are excluded. Two further limits affect how far a transcript can be trusted as a record of Claude's input. Some messages that Claude received do not appear in it, and a message with the `user` role was not necessarily written by a person.